Token counting is the Claude API feature that shows how many tokens a request uses on a specific model. You count the request with that model's ID, because the result depends on the model's tokenizer. Tokens are the pieces of text that models process, and two further things influence how many a text produces: its language and the type of content.